An online bike shop's assistant asks for a stock count, and the conversation stalls because nothing happens next. The Claude Messages API doesn't run client tools. They are functions in the application's own code, and the application completes the loop in three steps. It extracts `name`, `id` and `input` from the `tool_use` block, runs the matching function, and sends a new request with two added messages: an `assistant` message with the response's `content` unchanged, then a `user` message with a `tool_result` for each `tool_use` block. With the Python SDK and Claude Haiku 5.5:

```python
import anthropic

client = anthropic.Anthropic()

stock_tool = {
    "name": "check_stock",
    "description": "Returns the number of units in stock for a SKU.",
    "input_schema": {
        "type": "object",
        "properties": {"sku": {"type": "string", "description": "The product SKU."}},
        "required": ["sku"],
    },
}
handlers = {"check_stock": lambda sku: "4 in stock"}
messages = [{"role": "user", "content": "Is SKU GR-54 in stock?"}]

response = client.messages.create(
    model="claude-haiku-5-5", max_tokens=1024, tools=[stock_tool], messages=messages
)

results = [
    {
        "type": "tool_result",
        "tool_use_id": block.id,
        "content": handlers[block.name](**block.input),
    }
    for block in response.content
    if block.type == "tool_use"
]

if results:
    messages.append({"role": "assistant", "content": response.content})
    messages.append({"role": "user", "content": results})
    continuation = client.messages.create(
        model="claude-haiku-5-5", max_tokens=1024, tools=[stock_tool], messages=messages
    )
```